The MCP Governance Working Group encourages mentorship in the Model Context Protocol project as a culture. In v0.1 of its charter, this does not take the form of a formal pairings program. The group also stewards practice for how people move across the tiers of the contributor ladder, the path along which contributors advance, and it does so in coordination with SEP-2148.